**The `glob`, `grep` and `read` entries in `anthropic_beta_agent`**

`glob`, `grep` and `read` are per-tool entries in the `tools.agent_toolset_20260401.configs` list of `anthropic_beta_agent`, the resource that defines a Claude Managed Agents agent in the Anthropic Terraform provider (anthropics/terraform-provider-anthropic, public beta). Each of the three accepts exactly two attributes, and both are optional. The Boolean `enabled` makes the tool available to Claude or not, and `permission_policy` governs whether its calls need confirmation.

```terraform
tools = [{
  agent_toolset_20260401 = {
    configs = [
      { glob = { enabled = true, permission_policy = { always_allow = {} } } }
    ]
  }
}]
```